**Subscribed through the App Store or Google Play and given a gift**

If your current Claude plan came through the iOS App Store or Google Play Store and is still active, a gift has to wait. You can claim it after that subscription has ended, and you won't lose it to expiration in the meantime. This waiting rule for mobile subscribers is part of how Claude gift subscriptions work, along with the requirement to redeem on the web.